Felix maintains a Linux app for a podcast crew. He has already asked it to record to the cloud, and now he wants a log line at the moment recording actually begins.

The Zoom Video SDK for Linux communicates through callbacks on a delegate, the listener class registered with `addListener`. The Zoom plugin's SDK architecture guide, in anthropics/knowledge-work-plugins, shows that cloud recording status arrives in `onCloudRecordingStatus`:

```cpp
void onCloudRecordingStatus(RecordingStatus status,
                            IZoomVideoSDKRecordingConsentHandler* handler) override {
    if (status == Recording_Start) {
        printf("Recording started\n");
    }
}
```

The callback has two parameters, a `RecordingStatus` and a pointer to an `IZoomVideoSDKRecordingConsentHandler`. The status `Recording_Start` indicates that recording has started, and the example reads only that first parameter. Felix overrides the method in his delegate and writes his log line inside the `if` block.